**Q: What does it look like when Cowork does a vendor intake form? I'm picturing it handing me text that I then type into the portal myself.**

Claude does the typing. With the Claude in Chrome connector turned on, Claude in Cowork opens your procurement portal in a new browser tab and fills out the intake form directly, reading the vendor's details from files in the folder you chose. In Claude Academy's vendor onboarding example, Claude completes the form for a vendor called Meridian Solutions and reports: "I've completed the vendor intake form in your Chrome tab. The form is ready for you to review and submit." In that example, the final check and submission stay with the user. Log into the portal before starting, since Claude works within your authenticated session.